New engineers need to learn two things: the codebase itself and how to use Claude Code in that context. To cover both, Anthropic's guide to scaling agentic coding puts reading the project's CLAUDE.md file, the document of repository conventions and project-specific behaviors, on the onboarding checklist. A related suggestion applies only to projects whose branches follow significantly different patterns; for those, the guide proposes keeping CLAUDE.md content specific to each branch.